Reliable refactoring assistance, accurate suggestions and better understanding of PHP code are what a Claude marketplace listing promises while developers handle their PHP files in the usual way. Claude obtains them from a language server, Intelephense, which has to be set up globally with `npm install -g intelephense`. Per the listing, this enhanced PHP intelligence arrives automatically once a user has installed the Claude Code plugin called PHP LSP.